Three municipalities each supply their own data-import scripts to a transit-planning consultancy, and an agent executes them without review. The developer wants the cheapest layout that keeps one city's scripts away from the others' work, and sketches three workspaces under a single Google Cloud project.

That sketch doesn't hold for self-hosted Managed Agents on Claude Models on Google Cloud (Anthropic managed), where the feature is in beta. There you write your own worker, the process that calls the Environments Work endpoints, and it authenticates with Google Cloud credentials. Its IAM role covers every workspace in the project, so adding workspaces does nothing to narrow what the worker can reach.

The unit of separation is the project: each untrusted workload gets its own. The consultancy creates three Google Cloud projects, one per municipality, and runs tool calls where they can't reach the worker's cloud credentials or the metadata server.